A sales director at a manufacturing company is skeptical of AI rollouts and wants examples of real teams using a desktop agent before he approves one. He also doubts that another company's experience applies to his industry. Anthropic's guide to deploying Claude Cowork, its agent for desktop work, was announced on April 29, 2026, and offers two sets of examples. It describes how Anthropic's own finance, legal, sales and product teams use Cowork in production, and it includes customer stories from Thomson Reuters, Zapier and Jamf. On his doubt, Anthropic says that while many examples come from its own teams and customers, "the patterns and lessons learned are broadly applicable across industries and companies." That is Anthropic's own claim, which he can weigh by reading the account of its sales team and the three customer stories.